A security-minded developer at a print shop notices that her upload links can still write for a while after artwork arrives from Claude. A file could change after she inspects it.

Claude's file transfers, using the experimental MCP extension `io.modelcontextprotocol/files`, address this on the second tool call, after `requestState` and the arguments check out. If the upload target can still overwrite the staged file, the MCP server copies it to a place in staging that is new for each call and that the target can't write. It uses the copy from then on.

The server then confirms with its storage that each file it gave a target arrived, and checks the size. It checks the bytes if the tool restricts the type, and verifies the digest if the schema requires one. If a check fails, it returns a result with `isError: true` and doesn't run the tool.